# How to Set Up the Brand Voice Plugin for a Project

Brand Voice is a partner-built plugin from Tribe AI for Claude Cowork, kept in the `anthropics/knowledge-work-plugins` repository. It finds a company's brand materials, turns them into guidelines and applies those guidelines to AI-generated content.

**1. Get oriented in the plugin folder.** The manifest is `.claude-plugin/plugin.json`. Beside it are `.mcp.json`, which defines 7 MCP server connections, a `README.md`, and four directories: `agents/`, `commands/`, `settings/` and `skills/`.

**2. Create the per-project settings file.** The template ships in `settings/`, and your copy belongs in your own project:

- Copy from: `settings/brand-voice.local.md.example`
- Copy to: `.claude/brand-voice.local.md`

**3. Fill in the copy.** Enter your company name, the platforms you have enabled, and any brand material locations you already know about.

**4. Connect at least one platform.** The plugin's README recommends Notion. Notion AI Search is the plugin's federated discovery engine, and the README says that this one API searches 8+ platforms via connected sources. Google Drive and Slack are handled differently: both are native Claude integrations, so neither needs an MCP connector.

**5. Run the slash commands.** Each is defined by one of the three files in `commands/`, namely `discover-brand.md`, `generate-guidelines.md` and `enforce-voice.md`:

```
/brand-voice:discover-brand
/brand-voice:generate-guidelines
/brand-voice:enforce-voice Write a LinkedIn post announcing our new feature
```

The first searches connected knowledge bases for brand materials, the second produces guidelines from the discovery report, and the third is for creating content. The README notes that Brand Voice currently works at the individual level, with team-wide enforcement described as coming soon.